**Every time Claude finishes a plan in Claude Code it asks me whether to proceed, and I always say yes. Can I skip that one prompt?**

That prompt comes from `ExitPlanMode`, the tool Claude calls after presenting a plan. A `PermissionRequest` hook can approve it for you. Add this to `~/.claude/settings.json` (it needs `jq`):

```json
{
  "hooks": {
    "PermissionRequest": [
      {
        "matcher": "ExitPlanMode",
        "hooks": [
          {
            "type": "command",
            "command": "jq -c '{hookSpecificOutput: {hookEventName: \"PermissionRequest\", decision: {behavior: \"allow\", updatedInput: .tool_input}}}'"
          }
        ]
      }
    ]
  }
}
```

Because the matcher names only `ExitPlanMode`, all other prompts behave as before. Keep the `updatedInput` field: this tool requires user interaction, and Claude Code ignores an allow for it that lacks `updatedInput`.